**I assume the WooCommerce Customer Support by Chatway plugin has some way to tell me whether a customer has raised the same problem before I reply. Is that correct?**

That's correct, and the skill for it is chatway-customer-context. It reviews a customer's history, previous issues and past interactions in Chatway before a response is written. The plugin's Claude marketplace listing says to use it when asked for customer history, repeat issues, account context or a handoff brief. Your question about a problem coming up again falls under repeat issues. What it examines is the customer's record in Chatway, since the plugin works with Chatway conversations and lacks direct access to live orders.